AI-Powered Email Processing is the third common pattern in the action-creator skill of Anthropic's email-agent demo (claude-agent-sdk-demos repository). A one-click action following it fetches an email with `context.emailAPI.getEmailById(emailId)`, analyzes it with `context.callAgent({ prompt, maxTokens })`, acts on the result, for example through `context.sendEmail`, and returns a summary. The skill illustrates it with a bug report:

```typescript
const email = await context.emailAPI.getEmailById(emailId);
const analysis = await context.callAgent({
  prompt: `Analyze this bug report: ${email.body}...`,
  maxTokens: 1000
});
await context.sendEmail({ to: "engineering@company.com", ... });
```